Tomás, a site reliability engineer, worries that an AI assistant setting up his agent project will rely on outdated knowledge of the library. The `/new-sdk-app` command, from the agent-sdk-dev plugin in Anthropic's claude-plugins-official repository, addresses this by telling Claude to read the official Claude Agent SDK documentation with WebFetch before starting, so that its guidance is accurate and up to date.

The reading has an order. Claude begins with the overview at https://docs.claude.com/en/api/agent-sdk/overview. Next comes the reference for the chosen language: https://docs.claude.com/en/api/agent-sdk/typescript or https://docs.claude.com/en/api/agent-sdk/python. Last are relevant guides mentioned in the overview, such as Streaming vs Single Mode, Permissions, Custom Tools, MCP integration, Subagents and Sessions, plus any others that fit the user's needs. If Tomás picks Python, the Python reference is the one Claude is told to read.